**Question: Why would the same `user.interrupt` call do nothing on one thread and give me a 400 on another? Neither was running.**

They were in different states. Claude Managed Agents (beta) treats an idle thread and a terminated thread differently. When the thread is idle with the stop reason `end_turn` or `budget_reached`, the interrupt is a no-op. When `session_thread_id` names a thread that has terminated, the request fails with a 400 error, so code that loops over thread IDs should skip terminated threads or handle that response.

Not every idle interrupt is harmless. On a child thread blocked on `requires_action`, it closes pending tool calls with error results. On a self-hosted session left `idle` after its worker failed the claimed work item, it re-queues that work.